**Our team writes its weekly status report in a very particular way, and I'm tired of explaining it to Claude every time. Can it just learn our method?**

Yes, with Skills. A skill teaches Claude how to do a task your way. It is made of reusable instructions, scripts, and resources, and Claude loads it when it is relevant to the work at hand. For your status report, a skill could hold the instructions that describe your team's format, along with any scripts or resources the task needs. Skills are the right fit whenever the request amounts to "do this task the way my team does it." They differ from Connectors, which give Claude access to your tools and data; a skill supplies the method.